**Matching an app's audience to a SMART scope prefix**

The kind of client being built determines which SMART on FHIR scope prefix applies. Backend services, whose access follows a policy configured in advance, use `system/`. Apps for providers, whose reach is set by the permissions of the user, use `user/`. Apps for patients, which require a `patient` launch context identifying the current patient, use `patient/`. This three-way split of scope types is tabulated in `smart-auth.md`, a reference file of the fhir-developer skill in Anthropic's Claude for Healthcare plugin.